# Decision Guide: Evaluating the On-Call Kit Outside CI

Anthropic's On-Call Kit (`anthropics/oncall-kit` on GitHub) has Claude investigate alerts in a team's incident channel and propose fixes, leaving mitigation decisions to humans. These questions help a non-CI team judge whether to adopt it.

**If the concern is that the templates use CI vocabulary:** those names are placeholders rather than defaults. The mining phase of the `oncall-setup` skill (a skill is a markdown instruction file for one job) works from the team's own incident history and discovers the failure classes found there.

**If the concern is that CI fixes will not apply elsewhere:** the README holds that the resolution patterns transfer. Its example is a payments team, whose card-declines reference would carry a "proposing a ramp-down" block. To see how that pattern is written, read `skills/triage/references/deploy-rollout.md`, where it is worked through.

**If the team wants a full non-CI example, or a sense of the human effort involved:** open `examples/run1-webshop/`. That directory holds a complete run outside CI, including the filled policy file, with about 2 hours of total human time. The run is fictional, so the figure describes that example and is not a measurement from a real team.

**If the team needs guaranteed bug fixes or feature work from upstream:** the kit does not offer them. It is provided AS IS, and nobody monitors its issues or pull requests. The README therefore makes no guarantee that bugs will be fixed or that requested features will be implemented.